**How much of PostHog does the Claude Code plugin actually cover? And do I have to write API requests myself?**

According to its listing in the Claude plugin marketplace, the PostHog plugin for Claude Code gives access to 27+ PostHog tools. Those tools cover five kinds of work: querying insights, managing feature flags, running A/B experiments, tracking errors and analyzing LLM costs. You do not write the requests. All of it goes through natural language, and Claude handles the API calls. A prompt such as "Create a feature flag for 50% of users" is the kind of instruction the listing gives as an example.